**`fast_supported` and `inference_geo_supported`**

These two fields belong to an entry of `models.settings`, the setting that changes or extends the model catalog of a self-hosted Claude Managed Agents server. `fast_supported` says whether the model accepts `speed: "fast"`. `inference_geo_supported` says whether the model accepts `inference_geo`. For a model that you add to the catalog, `fast_supported` is required, with one exception: it can be omitted when the ID is a known model's ID followed by a hyphen and more text.